**Leftovers from the model that refused mid-stream**

A Claude stream that changes models halfway can leave earlier blocks in the turn: thinking, `connector_text`, `tool_use`, and `server_tool_use` calls with no result. When that turn is resent as history, those sitting before the last `fallback` block (the handover marker) should be left out. Python, TypeScript, and Ruby developers must do that in their own code. C#, Go, and Java developers get it automatically. The component that differs is the client-side fallback middleware (beta): `BetaRefusalFallbackHandler` in C#, `betafallback.BetaRefusalFallbackMiddleware()` in Go, and `BetaRefusalFallbackInterceptor` in Java.